**`stop_reason: "schema_enforcement_failed"`**

`schema_enforcement_failed` is a `stop_reason` in the beta Claude Messages API. It reports that the model's output didn't match the schema of your output format or of a strict tool. Two actions follow when it appears: discard the response, and don't run its tool calls. A `stop_details` type with the same name, `schema_enforcement_failed`, describes the same mismatch between output and schema.